Hannah is a freelance copywriter with many tools connected, and today she only wants brand material from her Notion and Box accounts. On another day she may want results focused on one particular company.

Tribe AI's Brand Voice plugin for Claude Cowork handles both cases through the optional argument of its `/brand-voice:discover-brand` command, which searches connected platforms for brand materials. The command file declares this hint:

```
argument-hint: "[company name or platforms to search]"
```

When the argument includes a company name, the command tells Claude to use it for targeted searches. When it names platforms, the search is limited to those platforms. So Hannah can write Notion and Box after the command to leave her other tools out, or write a company's name to target the search. The command also runs with no argument at all.